A platform architect wants to compare two ways of building an automated code reviewer. The comparison would mean little to him if each example worked on a different change.

In Anthropic's claude-cookbooks repository, two notebooks read the same `pr_review/` fixture: the Claude Managed Agents notebook `CMA_review_pull_requests.ipynb` and `claude_agent_sdk/pr_review_crew/pr_review_crew.ipynb`. They therefore follow the same pull request while finding, proving and fixing its bugs. The listed runtime is about 10 minutes.

The fixture, in `managed_agents/example_data/`, has three pieces. `tinyshop/` is a small shop service with its tests. `patches/postage_quote.patch` is the pull request, which adds a shipping quote button to the order page and brings a bug that its own tests miss. The three prompts are `prompts/find.md`, `prove.md` and `patch.md`.